"Matter-specific overrides" is a section of the `matter.md` template in the commercial-legal plugin's matter-workspace skill (anthropics/claude-for-legal). It lists deviations from the practice-level playbook that apply to that matter and only that matter. The template gives three illustrative examples, on the LoL cap, tone toward the counterparty and governing law:

```markdown
- [e.g., "LoL cap: client requires 24 months, not house standard 12."]
- [e.g., "Tone: relationship-preserving — counterparty is a strategic partner."]
- [e.g., "Governing law: must be English law, not Delaware."]
```